**Q: I'm a bookkeeper looking at the FreshBooks connector for Claude. Which financial reports can it actually pull?**

The FreshBooks connector for Claude provides five accounting report tools, all with the `accounting-reports` prefix:

```
accounting-reports__get_balance_sheet_report
accounting-reports__get_general_ledger_report
accounting-reports__get_profit_and_loss_report
accounting-reports__get_revenue_by_client_report
accounting-reports__get_trial_balance_report
```

As the names indicate, these cover the balance sheet, the general ledger, profit and loss, revenue by client and the trial balance. You ask Claude your question in plain language, and the answer is pulled directly from the FreshBooks account. The connector is read-only, so it answers questions about the business and makes no changes to the books.